**Facts that break an agent's reasonable assumptions**

Some environments behave in ways that a sensible guess gets wrong, and an agent will make the resulting mistakes if nobody warns it. A skill built on Agent Skills can collect concrete corrections for those cases in one list. Broad guidance like "handle errors appropriately" doesn't belong there, because the list is for specific facts about the environment. This list is called a gotchas section, and it is the most valuable content in many skills.